Spending is held down in two ways in Anthropic's Python example of batch content moderation on the Claude API. One is the batching itself, which puts multiple user messages in a single prompt when real-time moderation isn't necessary. The other is the selection of a Haiku model for lower costs. In the call to `client.messages.create`, that model is identified as `claude-haiku-4-5-20251001`:

```python
model="claude-haiku-4-5-20251001",
```